`tool-permissions.ts` and `interrupt.ts` are two TypeScript reference examples for Claude Managed Agents clients. The first covers the `user.tool_confirmation` round-trip, in which the client allows or denies a tool call that evaluated to `ask`. The second demonstrates stopping a session. It sends `user.interrupt` the moment a `span.model_request_start` event shows up on the stream, drains the stream until the session is idle, and then verifies the outcome by calling `sessions.retrieve()`.